Before moving Claude's sandbox onto its own servers, a visual-effects studio asks whether its list of permitted and refused hosts will keep working there.

Those rules are domain entries in a Claude Tag Bundle, managed through the Claude Tag API (beta, Claude Enterprise organizations only, beta header `experimental-claude-tag-2026-10-21`). They take effect through Agent Proxy, Claude Tag's network layer. When a request passes through Agent Proxy, a matching allow entry lets it through and a matching block entry refuses it.

The entries need Agent Proxy in the path, and a self-hosted environment might bypass it. An environment is the sandbox that Claude works in. The studio should therefore confirm whether requests from its self-hosted environment go through Agent Proxy before it counts on any domain entry, and especially on a block entry, to control those requests.